# Restricting a ZDR Workspace on Claude Platform on AWS

Claude Platform on AWS controls access through AWS IAM. Each API route maps to an action in the `aws-external-anthropic` namespace, and a policy can target one workspace through that workspace's ARN. This lets an administrator switch off individual features in a single workspace.

One use is a workspace that handles Zero Data Retention (ZDR) data, which must not persist server-side. For such a workspace it is useful to block batch processing and file upload, and the following policy does so:

```json
{
  "Version": "2012-10-17",
  "Statement": [
    {
      "Effect": "Deny",
      "Action": [
        "aws-external-anthropic:CreateBatchInference",
        "aws-external-anthropic:CreateFile"
      ],
      "Resource": "arn:aws:aws-external-anthropic:us-west-2:123456789012:workspace/wrkspc_01AbCdEf23GhIj"
    }
  ]
}
```

`CreateBatchInference` authorizes `POST /v1/messages/batches`, and `CreateFile` authorizes `POST /v1/files`. Once both are denied, the principal holding the policy cannot submit a batch or upload a file in the workspace named by `Resource`. Synchronous inference is a separate action, `CreateInference` for `POST /v1/messages`, so this statement leaves it available.

Leaving an action available differs from granting it. The policy contains only a `Deny` statement, so it gives the principal no permissions at all. It has to be attached next to a policy that allows something, for example the AWS managed policy `AnthropicInferenceAccess` or a custom policy that permits synchronous inference on the one workspace. In that pair, the Allow policy supplies the ability to call the Messages endpoint, and the Deny policy blocks batch creation and file upload.